Still listed, still readable, but possibly unable to accept a new message: that is the state of a claude.ai chat whose session in the cloud was deleted. Content that only the session held can be gone too. The situation arises after a classic project (one that bundles chats) is upgraded to the new projects experience, which moves most of the owner's sessions there. The Compliance API for Claude Enterprise keeps serving the messages through Get chat messages, and removing the chat itself takes Delete chat. The call that can delete such sessions is Delete project on the new project.